**Q: My MCP lookup tool has `readOnlyHint: true`. Since `destructiveHint` defaults to true, do I also need to set it to false so the two don't contradict each other?**

No. In the Model Context Protocol (MCP) specification, version 2026-07-28, `destructiveHint` is meaningful only when `readOnlyHint == false`, and the same condition applies to `idempotentHint`. With `readOnlyHint: true`, which indicates that the tool does not modify its environment, those two `ToolAnnotations` properties carry no meaning, so the default `destructiveHint: true` creates no contradiction. This is enough:

```json
"annotations": { "readOnlyHint": true }
```

The two properties become relevant for tools that are not read-only, where `destructiveHint` separates possibly destructive updates from additive ones and `idempotentHint` says whether repeat calls with the same arguments have no additional effect. All three are hints without guarantees.